Who sets the rules for how data is handled and retained when Claude is called through the `bedrock-mantle` endpoint? Amazon Bedrock does, since it governs data handling for Claude in Amazon Bedrock. Questions on the subject are answered by AWS documentation, specifically the page of the Amazon Bedrock user guide titled "Data protection in Amazon Bedrock".